**Bio-Research plugin**

The Bio-Research plugin is one of the plugins in Anthropic's GitHub repository anthropics/knowledge-work-plugins. It connects Claude to preclinical research tools and databases for tasks such as literature search, genomics analysis and target prioritization, with the aim of accelerating early-stage life sciences R&D. Its intended users are life science researchers. The plugin can be used with Claude Cowork, or it can be installed directly in Claude Code.